A workspace administrator doing spring cleaning wants to find the skills with the fewest users. She sorted by user count and got the most popular ones at the top instead.

On the Claude API's Get Skill Usage endpoint, for Claude Enterprise organizations with a `read:analytics` API key, the `order` parameter sets direction as `asc` or `desc`. It defaults to `desc` when `order_by` names a metric, giving a top-N ranking, and to `asc` for the endpoint's own sort column, `skill_name`. She needs to flip it:

```
GET /v1/organizations/analytics/skills?order_by=distinct_user_count&order=asc
```

With `order_by` omitted, `order` applies to the default sort field. Sending `order` alone returns 400 if the request has `group_by[]` or a filter on `product`, `rbac_group_id` or `user_id`, and `order_by` is rejected in those cases too.